**Q: Reviewing a pull request and I see `fallbacks` in a Claude API call. What does that do?**

That field is how a request asks for server-side fallback on the Claude API. Fallback means that another model takes over a request that Claude refused, and `fallbacks` is the request field for having it happen on the server. For your review, keep in mind that the field has rules of its own. Among them is how the settings of each attempt resolve, which determines the settings that a given attempt runs with. Check the pull request against the Server-side fallback requests reference, which holds the rules for `fallbacks` and the per-attempt resolution.